The Abo Fles plugin, listed in the Claude marketplace on claude.com, does more than choose a Claude model and effort level for each subagent. Its listing names four further things that it includes: specialist reviewers, a question judge, a git guard and a work memo. These appear in the plugin's summary alongside its model selection and per-task receipt.